Filtering mail, marking it as spam and moving it to the trash are covered by seven tools when Claude is connected to Gmail. Grouped by task, trash first, then spam, then filters, they are:

```
trash_message
trash_thread
mark_message_spam
mark_thread_spam
unmark_message_spam
create_filter
list_filters
```

That makes two trash tools, three spam tools and two filter tools. Each of them is provided by the Gmail connector for Claude, which the Claude marketplace on claude.com lists.